# Lab: smoke-test a new key against the Safety Cases API in Python

In this exercise you verify that a Console Admin API key on Claude Platform can list Safety Cases, which are the cases Anthropic sends your organization to investigate and respond to. The API is a beta part of the Compliance API, which must already be on.

**Prepare.** Have an organization admin create a Console Admin API key now, with no scopes to choose. Don't reuse a key that predates the API's availability to your organization, since it never gains access, and don't use a test organization's key, which doesn't get it. Set `ANTHROPIC_ADMIN_KEY` to the key.

**Run** this with the Anthropic Python SDK:

```python
import os
import anthropic

client = anthropic.Anthropic(api_key=os.environ["ANTHROPIC_ADMIN_KEY"])

cases = client.beta.compliance.review.cases.list(
    order_by="updated_at",
    order="asc",
    limit=100,
)

for case in cases:
    print(case.id, case.status.type, case.updated_at)
```

**Interpret the HTTP status.**

- With 200, the key can list Safety Cases. The loop prints nothing when the list is empty, and that still counts as a pass.
- With 401, 403, or 404, the key can't list them. Make sure the full key was sent, then create another Console Admin API key and run the script again.
- If the replacement key gets 403 or 404, the API isn't available to your organization.

**Clean up.** Delete the Console Admin API keys that you no longer need, including extras from retries. Every one created while the API is available has access to it, so limit who can create and hold them.